**Our Okta authorization servers normally use an internal audience name. Can I pick my own for tokens that go to Anthropic?**

No. For Workload Identity Federation with Okta, Anthropic validates the token's `aud` (audience) claim against one fixed value, `https://api.anthropic.com`. Set the audience of your Okta custom authorization server to that exact string, and the access tokens it issues will carry it as `aud`.

The same value appears in the `match` object of an example Anthropic federation rule, next to the service app's Client ID:

```json
"match": {
  "subject_prefix": "0oa1b2c3d4e5f6g7h8i9",
  "audience": "https://api.anthropic.com"
}
```

You can apply the audience to the default authorization server or create a new custom authorization server for it.